**Header casing and set-valued headers in anthropic-sdk-ruby**

The casing a header name has on the wire is decided by `Net::HTTP`, which re-canonicalizes it, even though the Anthropic Ruby SDK ignores case when it compares names internally. Overwriting is a separate hazard that the CLAUDE.md contributor guide flags: one header must keep its earlier values, so new entries are added and duplicates removed using the merge helper that already exists. That set-valued header is the helper-telemetry header.